**The scan that worked alone but not in a batch**

Yuki digitizes posters for a museum using an agent on Claude Managed Agents, a beta in the Claude API. A large scan was described correctly when sent by itself. Sent alongside dozens of other scans, the same image was skipped.

Listing events with `GET /v1/sessions/{session_id}/events` turns up a `session.error` event whose `error.type` is `image_dimensions_too_large_error`. It means the agent went on without an image because the image's width or height is over the limit.

The limit is not the same for every request: it is lower on a model request with many images. An image that fits in a small request can therefore exceed the limit in a crowded one. Yuki scales down her largest scans before sending batches, and she treats this error as a sign that an image went unseen.